**One result field, whether the handler returns words or a PNG**

Handlers for the Claude API's computer use toolset (`computer_toolset_20260801`) don't all return the same type. Typing can be confirmed with a string such as "typed: hello", while a screen capture comes back as a list holding a base64-encoded PNG image block. Both go straight into the `tool_result` field named `content`. The Python function below builds the list for a `screenshot` call; `PLACEHOLDER_PNG` is a stand-in for the real captured image data.

```python
def capture_screenshot() -> list[ImageBlockParam]:
    return [
        {
            "type": "image",
            "source": {
                "type": "base64",
                "media_type": "image/png",
                "data": PLACEHOLDER_PNG,
            },
        }
    ]
```